"Session failed to start: the environment's setup script exited with an error" is the Claude Tag message for a broken setup script, which runs as a session starts. The script belongs to the environment used by the scope, meaning the Slack channel or wider level where the environment is set. Every session in that scope runs the same script at start. Fix the script in the environment settings, then mention Claude in the thread to retry.